Leila builds an internal helper for a property management firm. She has started hard-coding sequences in Python: fetch the date, add the notice period, create the reminder. Every new kind of request seems to demand another hand-written sequence.

Tool use with Claude on Amazon Bedrock offers a different design. Tools are functions the application offers to Claude, each described by a JSON schema. In the example from the Claude Academy course "Claude with Amazon Bedrock", Claude is given several tools, automatically breaks a request into logical steps, and explains its plan before executing each tool call. One sentence about a doctor's appointment in 100 days ran `get_current_datetime`, `add_duration_to_datetime` and `set_reminder` in sequence.

Leila puts all her schemas in the tools array, routes each name in `run_tool`, and loops until the stop reason is not "tool_use".